# Decision guide: a project tag value was rejected

Tag keys for project tags, a beta feature of the Claude Admin API, come in two kinds. Some take only values on their list, and others take any value. Several `400` errors depend on that distinction, and the code in `error.details.error_code` tells you what to do next.

**Did you get `tag_value_not_on_list`?**
The key takes only listed values, and yours isn't active on the list. If the value is new, add it. If it's archived, an owner has to restore it.

**Did you get `too_many_listed_tag_values`?**
The list has reached its limit on active values. An owner can archive values in claude.ai.

**Did you get `tag_key_not_list`?**
The key takes any value, so listing its values or adding to them isn't possible. Skip the add step and set the value on the project.

**Did you get `tag_value_archived`?**
A key that takes any value can still keep a list, and your value is archived on it. Choose a different value.

**Did you get `invalid_tag_value`?**
The value breaks one of the rules for values. Send one that follows them.

**Did you get `tag_key_archived`?**
The problem is the tag key, which is itself archived, and not the value you picked.

An archived value therefore produces a different code depending on the kind of key:

| Kind of tag key | Code for an archived value | Fix |
| --- | --- | --- |
| Only values on its list | `tag_value_not_on_list` | Have an owner restore the value |
| Any value | `tag_value_archived` | Use another value |